Yusuf, a teacher experimenting with a weather tool for his geography lessons, types a new server entry into Claude's settings file. He switches back to the chat window, which has been open all morning, and wonders why nothing has changed.

Editing `claude_desktop_config.json` is not the final step in adding a Model Context Protocol (MCP) server to Claude for Desktop. Two actions follow the edit: saving the file, and then restarting Claude for Desktop. Yusuf had done neither; his editor tab still held unsaved text, and the app had been running since before he started.

He saves his entry under the `mcpServers` key and restarts the app. The MCP interface elements show up in Claude for Desktop only when at least one server is properly configured, so if they are missing after the restart, his entry's name, `command` and `args` are what he reviews next.